**Q: What happens when Claude Fable 5 gets a bad image, say mirrored or full of noise? And how is it on clean but dense ones?**

For flipped, blurry, or noisy images, Claude Fable 5 is trained to use bash and crop tools to handle them, so those tools are worth having in a pipeline that receives poor-quality inputs.

On dense material the gain is accuracy. Compared with Claude Opus 4.8, Claude Fable 5 interprets dense technical images, web applications, and detailed screenshots with substantially higher accuracy. It often does so while using fewer output tokens, though "often" is the operative word: the token saving is common rather than guaranteed on every request.